The advisor strategy is a model orchestration pattern, that is, a way of dividing a job between models. A smaller, cheaper model does the work, and Claude Fable 5 sets the strategy. According to Anthropic, the pattern often matches frontier-level results at a fraction of the token cost. Anthropic walks through it in the on-demand webinar "Building on the Claude Platform: Claude Fable 5 and model orchestration patterns."